The Claude Marketplace is a marketplace that features Claude-powered tools, and its audience is enterprise customers. The tools it carries are built on Claude and come from Anthropic's own customers, who offer them as partner solutions. An enterprise that already has a spend commitment with Anthropic can use part of that commitment to buy from the Claude Marketplace.